**Where did Anthropic's enterprise AI transformation method come from? Did any actual companies have a hand in it?**

Anthropic says it built the method while working alongside companies that it describes as industry leaders. In its Enterprise AI Transformation Guide, it names three examples: Cox Automotive, Thomson Reuters and NBIM. The result, in Anthropic's words, is "a proven three-step approach to driving enterprise AI transformation at scale." The word "proven" is Anthropic's own characterization. The steps run from laying the foundation, through launching a pilot, to scaling impact across the business, and the guide walks readers through how to implement each of them.